**When was that message sent?**

Freelance developer Ines fills in her timesheet by looking back through the day's conversation with Claude in VS Code. After she switched to the other chat design, the times beside most messages seemed to vanish, and she began jotting them in a notebook.

The Claude Code VS Code extension shows when each message was sent through `claudeCode.showMessageTimestamps`. The setting defaults to `true` and requires extension v2.1.284 or later. With the **New Look** setting (`claudeCode.newLook`, which changes the design of the chat panel and sessions list) turned on, most timestamps appear on hover.

So Ines hovers over a message to read its time. If nothing appears, she searches VS Code's settings for `claudeCode.showMessageTimestamps` and checks that it is on. Someone who doesn't want times displayed turns the same setting off.